**Not approved** is one of two results of Anthropic's review of a Sign in with Claude OAuth app (beta). It leaves sign-in open to test users only, and you contact Anthropic support to request another review. The other result, **Active**, lets any Claude user sign in. Until a result arrives, the app shows **In review**, unless Anthropic approved it immediately, and test users keep their access. Anthropic usually emails the outcome to the person who published the app.